`skill_id` is the path parameter of the Claude API's List Skill Versions endpoint, `GET /v1/skills/{skill_id}/versions`. It is a string that serves as the unique identifier for the skill whose versions are being listed. One warning applies to these values: the format and length of skill IDs may change over time, so the shape of today's IDs is not guaranteed to stay the same.